How many third-party secrets can one end user's collection contain? In Claude Managed Agents, which is in beta under the `managed-agents-2026-04-01` header, the maximum is 20. A user who connects Slack through OAuth, Linear through a fixed bearer token and Notion through an environment variable has three credentials stored, well short of that number. The collection that this cap applies to is the vault, created in Python with `client.beta.vaults.create`.